# Responsibility matrix: who handles an unsupported constraint in structured outputs?

Claude's structured outputs accept only part of the JSON Schema language. Keywords such as `minimum`, `maximum`, `minLength` and `maxLength` fall outside that part. What happens to them depends on which SDK code prepares the request. The matrix uses `minimum: 100` on an integer field as the running case.

| Path | Before the request | After the response |
|---|---|---|
| Transforming helper that validates responses | Sends a plain integer and adds `{minimum: 100}` to the description | Checks the response against the original `minimum: 100` in your code |
| Transforming helper that does not validate responses | Sends the same simplified schema | Runs no check against the original schema |
| Java SDK | Leaves the schema untransformed; local validation rejects the constraint | Not reached when the local check rejects the schema |

Most SDK helpers belong in one of the first two rows. In both, Claude receives a schema that differs from the one you wrote.

The Java row involves two validators. Local validation is the SDK's own check and needs no request. Remote validation belongs to the API and runs when the request is received. The local one can be disabled.

The two validators can disagree. With an outdated SDK version, the local check might reject a schema that the API would accept. For a compatibility issue of that kind, import the option and pass it with your schema class, here one named `BookList`:

```java
import com.anthropic.core.JsonSchemaLocalValidation;
```

```java
.outputConfig(BookList.class, JsonSchemaLocalValidation.NO)
```

After this change the API still validates the schema it receives.